**`cache_control` in the context-generation request**

`"cache_control": {"type": "ephemeral"}` marks a content block for prompt caching. In the Claude Cookbook guide "Enhancing RAG with Contextual Retrieval" (September 13, 2024), the Python request that asks Claude to situate a chunk is a single user message with two text blocks. The first holds the full document in `<document>` tags and carries `cache_control`. The second holds the chunk prompt and has no such marker. The document is therefore cached and reused across its chunks.

```python
messages=[
    {
        "role": "user",
        "content": [
            {
                "type": "text",
                "text": DOCUMENT_CONTEXT_PROMPT.format(doc_content=doc),
                "cache_control": {"type": "ephemeral"},
            },
            {
                "type": "text",
                "text": CHUNK_CONTEXT_PROMPT.format(chunk_content=chunk),
            },
        ],
    },
]
```